Over lunch, a developer of a brewery's tap-scheduling tool tells a colleague that Claude's link to their internal servers is encrypted, so it presumably counts as a zero data retention (ZDR) feature too.

The guess is wrong. That link is an MCP tunnel on Claude Platform, which carries encrypted traffic to private Model Context Protocol (MCP) servers, and MCP tunnels are not eligible for zero data retention. The feature is a research preview. For the data-flow boundary and subprocessor details, the place to read is Security model on the MCP tunnels on Claude Platform page. Cloudflare, which provides the outbound transport, acts as a subprocessor for this research preview. It cannot read MCP request or response payloads. It does receive connection metadata: the egress IP address and a host fingerprint of the machine running its cloudflared connector, connection timing and byte-volume, and the tunnel's `*.tunnel.anthropic.com` subdomain.